Code ownership at an airline-catering firm is assigned by directory, and each squad runs one Claude Managed Agents agent. Sorting files into a folder per resource kind scatters a squad's work across the repository.

`ant apply`, the Anthropic CLI command that syncs resource files (`ant` 2.18.0 or later), also accepts one directory per agent:

```
agents/menu-planner/agent.md
agents/menu-planner/environment.yaml
agents/menu-planner/vault.yaml
agents/menu-planner/deployment-nightly.yaml
```

The pattern is `agents/<agent-name>/agent.md`, with the other files beside it and deployments named `deployment-<name>.yaml`. A file named for its kind alone, such as `agent.md` or `environment.yaml`, takes the directory's name, here `menu-planner`.

The vault file needs `type: vault`, since it sits outside `vaults/` and a filename never makes a vault. It defines only the container, with credentials added separately. A deployment's `vault_ids` still takes `vlt_...` IDs, copied from `claude-lock.json` after the vault is applied.